`investigation-add`, the skill in Anthropic's employment-legal (Employment Counsel) plugin that adds data to an open investigation, gives Claude two tasks once processing is done. Claude is to show the surface ratio together with the list of surfaced items, meaning the significant items it brought forward. Claude is then to prompt the user to update the sources checklist, but only if the new data covers a checklist item. The rules for the surface ratio are kept in the `internal-investigation` reference skill.